While tidying a cluttered workspace, an engineer on an employee-onboarding assistant archives an environment labeled "old" in Claude Managed Agents. The next morning the staging script, which still names that environment, cannot start its sessions, and the engineer goes looking for a way to bring it back.

None exists. New sessions cannot reference an environment that has been archived, and the same rule applies to an archived agent. Archiving either one is permanent, just as archiving a session is permanent. The staging script has to be pointed at an environment that has not been archived.

Before archiving an agent or an environment, check every script, scheduled job and deployment that starts sessions with it. Anything that may be needed again for new sessions should be left as it is.